While an agent arranges seating charts for a wedding-planning app, the developer's PHP script sleeps a few seconds, asks for news, and repeats. Updates arrive in clumps. Claude Managed Agents can push a session's activity as server-sent events (SSE), and the PHP SDK handles that stream in three steps: open it with `streamStream()`, iterate with `foreach`, and call `close()` after the loop.

```php
$streamingClient = new GuzzleHttp\Client(['stream' => true]);

$stream = $client->beta->sessions->events->streamStream(
    $session->id,
    requestOptions: ['transporter' => $streamingClient],
);

foreach ($stream as $event) {
    echo "{$event->type}\n";
    if ($event->type === 'session.status_idle' && $event->stopReason->type !== 'requires_action') {
        break;
    }
    if ($event->type === 'session.status_terminated') {
        break;
    }
}
$stream->close();
```

The `transporter` option must be a streaming Guzzle client, as the default buffered one never returns here. The seating request should be sent after the stream opens and before the loop starts, because earlier events are not delivered on it.